**Onboarding documents and connected systems disagree. Can the Wealthbox plugin for Claude handle that?**

Reconciling conflicting sources is part of what the `orchestrate-onboarding-data` skill does. This skill, one of five in the Wealthbox plugin for Claude, has three jobs. It builds a verified onboarding data set from uploaded materials and connected systems. It reconciles sources that conflict with each other. It also routes the resulting information and work to Wealthbox. On the plugin's Claude marketplace listing, the workflow appears as "onboarding data orchestration", the first of the advisor workflows offered for Wealthbox CRM.